**Resuming a transcript export after the weekend**

A developer pauses a long export on Friday and resumes it on Monday. The job reads a local session, one run on a user's machine, from Claude Platform's Compliance API at `GET /v1/compliance/apps/sessions/local/{session_id}/messages`. The saved token now returns HTTP 400 `invalid_request_error`:

```text
The page cursor has expired. Restart the walk without a page parameter; results will reflect the current retention boundary.
```

A walk is one pass through the pages. Cursors on this endpoint expire 24 hours after the walk began, so the clock runs from the start of the pass and not from the latest page.

The job has to start over with no `page` parameter. The new walk applies the retention boundary in effect at its start, so messages that aged out of the retention period over the weekend are no longer returned.